Suppose a Rust developer is looking for an optional capability in Anthropic's beta SDK and finds that it isn't the Admin API (`admin`), type-derived JSON schemas (`schemars`), a cloud platform client, OpenTelemetry spans (`opentelemetry-0_33`), the mock client (`test-util`) or system TLS (`native-tls`). More Cargo features exist beyond those. The place to look up the remaining ones is the docs.rs reference for the `anthropic` crate, found at https://docs.rs/anthropic.